The maintainer of an open-source terminal coding agent lets users pick any Claude model on the Claude API. To decide whether a long test run may continue in the background while the chat goes on, he keeps a hand-written list of model names, and he has to edit it by hand.

The background behavior is async tools on the Messages API, where the application answers a slow call with `status: "running"` and sends the result later. Only select models support it, and on the Claude API the Models API reports which. Before sending a request, his code can read this value for the chosen model:

```
capabilities.async_tools.supported
```

When the value shows support, the agent declares the wait tool in `tools` and sends running results. Otherwise it returns one ordinary `tool_result` after the tests finish. The hand-written list is no longer needed for the Claude API.